The chief financial officer of a logistics business learns that her investor reviews her monthly results with Claude. She asks which financial measures the review will look at, so that her package covers them.

If the investor uses the portfolio-monitoring skill from Anthropic's anthropics/financial-services repository, the financial key performance indicators (KPIs) it tracks are these:

- Revenue vs. budget, in $ and %
- EBITDA and EBITDA margin vs. budget
- Cash balance and net debt
- Leverage ratio
- Interest coverage ratio
- Capex vs. budget
- Free cash flow

The skill says to adapt the metrics to the company's sector. Three of the items, revenue, EBITDA with its margin, and capex, are stated against budget, so the budget figures for those lines belong alongside her actual results.